**Q: I've run a few large migrations, and I'm inclined to treat post-quantum as a standalone workstream. Does it really depend on our other security work?**

It does, according to Michael Moore, Cybersecurity Lead at Anthropic. In "Seven security projects for defenders to start now" (December 18, 2026), he says the post-quantum cryptography migration depends on the other projects in the article. He names three things that each make the migration shorter: a good inventory, automated certificate and key rotation, and a fast, safe path to production. The other six projects on his list are observability, an estate map, resilience, patching, security review, and incident response.